After each nightly reconciliation, an accounting product runs a cleanup script that loops over leftover workers to retire them. The developer also gets alerts when a worker shows as terminated before the job is over.

For workflow runs in Claude Managed Agents (beta), the script is unnecessary. A run executes a program the agent wrote, with each agent in a session thread, and the server archives every such thread no later than the end of the run. It can do so sooner, once the thread returns its result or the run finishes with it, so an early termination isn't proof of a fault.

A thread that is still running or waiting on the client at that point is stopped first. Archived threads remain in the thread list with status `terminated`.